**Turning off Claude Code hooks once, regardless of project settings**

Sometimes you want one Claude Code run with hooks off, even though the project's settings leave them on or set `disableAllHooks` to `false`. That calls for a value that outranks both project and local settings. Keep in mind that only a managed-level `disableAllHooks` can stop hooks an administrator defined in managed policy settings. For overriding the project's choice, supply the value on the command line with `--settings '{"disableAllHooks": true}'`.